# Why splitting a Skill into files keeps context small

Authors of Agent Skills decide which guidance goes in `SKILL.md`, the one required file, and which goes in side files. The choice matters because of when each part reaches Claude's context window.

At the top of the window sits the agent's core system prompt. Appended to it are brief snippets, one for each equipped Skill, whether that is bigquery, docx, nda-review, pdf, pptx or xlsx. The conversation follows. A Skill's full instructions are absent at this stage. They appear further down, inside the conversation, as stdout from a Bash call that Claude issues when it decides the Skill is relevant.

Consider the custom `pdf-processing` Skill, a different thing from the pre-built Skill called `pdf`:

```text
pdf-processing/
  SKILL.md
  FORMS.md
  REFERENCE.md
  scripts/
    fill_form.py
```

A user asks a model that supports Skills, such as `claude-opus-5-5`, to pull the text from a PDF and summarize it. Reading `SKILL.md` is the act that triggers the Skill, so Claude runs `cat pdf-processing/SKILL.md`. It then judges that form filling plays no part, leaves `FORMS.md` on disk, and completes the summary from the main instructions. Had the author pasted the form guide into `SKILL.md`, that text would have been loaded for a task with no use for it.

Claude Code offers a direct way to try this layout, because a custom Skill there is made by creating a directory and putting a `SKILL.md` file inside. Once the directory is in a Skills location, Claude finds the Skill and uses it automatically, without an upload.